Balancing quality against cost comes down partly to choosing a default effort setting, the control over how much a model reasons, checks, and explores ahead of its answer. Higher effort often means more tokens. A new model's arrival is the time to revisit that choice by testing each level again, which is the second practice Anthropic sets out in "How to evaluate new models."